Whether a tunnel client image exists is one difference between versions of MCP tunnels in Claude Enterprise. A search for such an image in the research preview's Helm chart 2 finds nothing, since that chart has none. The current release comes with a pair of images, one for the proxy and one for the client. The proxy image is named `tunnel-gateway`, and the client image is named `tunnel-client`. Helm, Argo CD and Docker don't check the signatures on these two images, so verify them before each install or upgrade.